A solo founder building a scheduling app on Claude keeps running into questions that she would rather put to a person who works on the product. She wonders whether Anthropic runs any gathering where that kind of direct conversation is on the program.

Code with Claude is Anthropic's developer conference, and it is aimed at people in her position. Anthropic describes it as a full day built for developers and founders. The day has three stated ingredients: live workshops, demos of the latest capabilities, and 1:1 office hours with the teams behind Claude. The office hours are the part that fits her need, since they are one-on-one sessions with Anthropic engineers. When Anthropic announced the 2026 edition on March 18, 2026, it offered two ways to take part: registering for the livestream or applying for one of the limited in-person seats.